The repository's own name decides its sandbox directory when you mount it in a Claude Managed Agents (beta) session and say nothing about location: the pattern is `/workspace/<repo-name>`. If your prompts refer to a fixed path such as `/workspace/repo`, you can choose that directory instead, as long as it sits under `/workspace`. The choice is made with the optional `mount_path` field of the `github_repository` resource, for example `"mount_path": "/workspace/repo"`.